**Testing my MCP tunnel proxy with `curl https://<proxy>:8080` gives `wrong version number`. That means my TLS setup is broken, doesn't it?**

No, that failure is expected. mcp-proxy, Anthropic's proxy in an MCP tunnel stack, listens in plaintext WebSocket, and the TLS session runs inside the WebSocket stream. An HTTPS request sent straight to port 8080 therefore fails with `wrong version number`.

The mcp-tunnels plugin's `/create-docker-mcp-tunnel` command says not to curl the proxy directly. Verify the tunnel through a Managed Agent in the Claude Console or through the Messages API instead, where Claude reaches your server at `https://<subdomain>.<tunnel-domain>/<path>`.